**GitHub Actions and auto mode after February 16, 2027**

GitHub Actions workflows that run Claude with auto mode have two acceptable version references once February 16, 2027 passes. A workflow can use this one:

```
@v1
```

Alternatively, it can use v1.0.298 or later. Anthropic gave this instruction under the scripts and CI part of its December 18, 2026 deprecation notice, which announced that auto mode will require server-side safety checks and that client-side checks will stop working on that date.